**Adding your own fields to a Claude API message type in TypeScript**

Suppose an app stores conversation messages with an extra `id` field. With version 1.0.0 of Anthropic's TypeScript SDK, which uses API version `2026-10-21`, the way to describe that shape for all roles is a type alias with an intersection:

```typescript
type StoredMessage = Anthropic.MessageParam & { id: string };
```

The earlier form, `interface StoredMessage extends Anthropic.MessageParam { id: string; }`, stops working, and so does a class that implements the type. Both fail because `Anthropic.MessageParam` is now a union with one type for each role. If only one role is involved, name that role's type instead.